**Midnight passed and access hasn't returned**

Fatima works from a time zone several hours behind UTC, and her teammate Arjun is several hours ahead of it. Arjun hit his daily spending ceiling, waited for local midnight, and was still blocked, while Fatima's access came back during her evening.

Claude apps gateway spend caps follow UTC, not the developer's clock. All caps reset at 00:00 UTC. Weekly caps reset on Monday, and monthly caps reset on the first of the month.

Arjun should convert 00:00 UTC to his local time to know when a daily cap clears. Someone who exhausts a weekly cap on Thursday waits until Monday at 00:00 UTC unless an admin raises it sooner. A reset only helps with caps above $0, because a `"0"` cap continues to block every request afterward.